The "Source set" of a social studies lesson from Anthropic's `k12-lesson-plan-creation` skill contains two real, high-quality sources, each cited by title, author, date and archive. Each gets one sentence saying why it was chosen, and a closing sentence states the tension or contrast the pair creates. Public-domain text (pre-1929, government documents) is excerpted as a `source_card`. An image, photograph, political cartoon or copyrighted text is not reproduced; it is named in Materials and in the phase that uses it.